Speed, reliability and scale decide how an answer in a model eval should be graded. Among the methods that are reliable for the answer and able to scale, the quickest one is the one to use. Claude Academy's Introduction to Evals course applies this rule to three candidates: checks written in code, called code-based grading; a second model acting as checker, called an LLM judge; and review by a person, called human grading.